# Uncertain outcomes in the Plugins API

An HTTP failure does not always mean that nothing happened. A client of the Plugins API, which manages plugins in Claude Enterprise organizations, faces this uncertainty in three cases: a `500` (internal error), a `503` (usually a temporary failure), and a response lost in transit. The client cannot tell whether the server acted, so the kind of request decides the next step.

**Requests that can be repeated.** Reading, validating a marketplace, changing the served version (the version that members get), setting an installation setting (who can use a plugin), and setting a marketplace default are all safe to send again. For a `503`, repeat with backoff and give up at a retry limit that you pick yourself. Backoff applies only to requests that are safe to repeat.

**Removals.** Deleting a plugin and removing an installation setting behave differently on the second try. If the first request went through, the repeat answers `404`. Read that `404` as success, provided that the IDs in the request are right.

**Uploads.** Creating a plugin or creating a version is the exception. The files might already be stored even though the client saw an error or saw nothing, so an upload should not be resent automatically.

The status alone is sometimes too coarse. Errors follow the standard Claude API error shape, and when one status has several causes that call for different handling, the body adds `error.details.error_code`. It also adds `error.details.plugin_id` or `error.details.plugin_version_id` when the cause involves a plugin or a version. An upload refused with `plugin_name_taken`, for example, can name the plugin that holds the name. When a failure stays unexplained, quote the body's `request_id` to support.